**Q: I'm writing a search tool for my MCP server and I'm unsure how tightly to check the arguments. What does Anthropic's example server accept as input?**

The complete example in the Node/TypeScript MCP guide of Anthropic's mcp-builder skill (anthropics/skills, for projects already on v1 of `@modelcontextprotocol/sdk`) is a server for a made-up Example Service. Its user search validates input with a Zod schema named `UserSearchInputSchema`. The `query` string must be 2 to 200 characters. `limit` is an integer from 1 to 100 that defaults to 20, and `offset` is an integer of at least 0 that defaults to 0. `response_format` accepts markdown or json and defaults to markdown. The schema ends in `.strict()`, which forbids extra fields. Without its messages and descriptions, it reads:

```typescript
enum ResponseFormat {
  MARKDOWN = "markdown",
  JSON = "json"
}

const UserSearchInputSchema = z.object({
  query: z.string().min(2).max(200),
  limit: z.number().int().min(1).max(100).default(20),
  offset: z.number().int().min(0).default(0),
  response_format: z.nativeEnum(ResponseFormat).default(ResponseFormat.MARKDOWN)
}).strict();
```